**Return and Cmd+Return for posting comments in Claude Slides and Claude Design**

Return posts a new comment or a reply on a deck or a design, and Cmd+Return does the same on a Mac. The Windows equivalents are Enter and Ctrl+Enter. After a new comment is posted, it opens with focus, the place your next key press goes, in its reply field. One exception applies: when you are editing a comment that was already posted, only Cmd+Return (Ctrl+Enter on Windows) saves the change.